**From a user's wish to a listener file**

Turning a request for email automation into working code ends with Claude returning a reference to the new listener and checking with the user that it fits what they meant. Earlier, Claude uses the Write tool to put a TypeScript file in `agent/custom_scripts/listeners/`, having chosen an event type that is most often `email_received`. When the request is vague, it first asks who the sender is, which keywords matter, what should happen and how urgent it is. These steps are laid down in the listener-creator skill of the email-agent demo in Anthropic's claude-agent-sdk-demos repository.